**Q: If I teach Claude Tag a preference in one channel, does it show up in the others? What about my DMs?**

Not when it is saved as a channel note. Channel notes are the kind of Claude Tag memory note that belongs to a single channel, and Claude uses them in later threads in that channel only. Each public channel and each private channel has its own set. A DM has its own notes too, and those are for you alone. The other kind of memory note, the workspace note, is the one that reaches across channels: Claude adds workspace notes only from public channels and can use them in every channel, private ones included.